Warranty emails at a bicycle manufacturer come from a Java system, and Henrik wants a separate trial project for AI-drafted replies. His team uses Maven, and he'd rather not trim down their enormous build file.

The Claude API quickstart supplies a short `pom.xml` for the Anthropic Java SDK. It declares `modelVersion` 4.0.0 and identifies the project as `com.example:quickstart`, version `1.0-SNAPSHOT`. Two properties set the compiler release to 25 and the source encoding to UTF-8. The sole dependency is `com.anthropic:anthropic-java` 3.27.0.

```xml
<project xmlns="http://maven.apache.org/POM/4.0.0">
  <modelVersion>4.0.0</modelVersion>
  <groupId>com.example</groupId>
  <artifactId>quickstart</artifactId>
  <version>1.0-SNAPSHOT</version>
  <properties>
    <maven.compiler.release>25</maven.compiler.release>
    <project.build.sourceEncoding>UTF-8</project.build.sourceEncoding>
  </properties>
  <dependencies>
    <dependency>
      <groupId>com.anthropic</groupId>
      <artifactId>anthropic-java</artifactId>
      <version>3.27.0</version>
    </dependency>
  </dependencies>
</project>
```

With JDK 25 or later and Maven on the `PATH`, and `QuickStart.java` saved in `src/main/java/`, Henrik runs `mvn compile exec:java -Dexec.mainClass=QuickStart`.